**Q: Code review question. A PR sets `strict: true` on our tools and `tool_choice` to `{"type": "any"}`. Our service runs Claude Mythos 5.1. Approve?**

Request a change. Combining `any` with `strict: true` applies only to models that accept forced tool use, such as Claude Fable 5 and Claude Opus 5. Claude Mythos 5.1 isn't one of them: it returns a 400 for `any`, as do Mythos 5.2, Fable 5.1 and 5.2, Opus 5.5 and 5.6, and Sonnet 5.5 and 5.6.

The `strict: true` half of the PR can stay. Pair it with `tool_choice` `{"type": "auto"}`, and it keeps the tool's arguments schema-valid when `stop_reason` is `tool_use`. The PR should also state the expected tool in the prompt and retry when Claude makes no call, because `auto` doesn't promise one.